**Telling Claude Code which state values a mod has**

Suppose a Claude Code mod called `hello-tabs` wants a numeric `count` and a `tab` that is either `'one'` or `'two'` in its reactive `$.state` storage. Those names and types are written in a type declaration file, such as `types/index.d.ts` within the plugin directory, grouped under a key matching the plugin's name. The TypeScript interface that receives them is `PluginState`, in the `'claude-code'` module:

```typescript
declare module 'claude-code' {
  interface PluginState {
    'hello-tabs': { tab: 'one' | 'two'; count: number }
  }
}
```